**Sites and runs where Claude doesn't offer a sign-in code**

Even after an admin lets Claude find one-time codes in Claude Desktop on third-party (3P), version 20.10192.0 or later, some places never get an offered code. These are the Google, Apple, Microsoft, Okta, Auth0, and GitHub sign-in pages, the sites of banks and payment services that the app recognizes, and any scheduled run. When Claude does offer a code, the user sees where it was found and decides whether to use it. Accepting it means selecting **Fill in** on the secure sign-in form, and the other option there is **Type it instead**.